**Using Pylon's EU host from a Claude Tag access bundle**

Admins who wanted Claude Tag credentials directed at Pylon's EU host gained that option on September 18, 2026, as part of the Claude Code 2.1.277 release. The option came from a change inside access bundles, where the item that could now be aimed at the EU host was the Pylon credential preset.